The Web Inspector UI is the browser-based front-end of Inspector V2, the redesigned Model Context Protocol (MCP) inspector, and it is built on Mantine and TypeScript. Under the Inspector V2 Working Group charter, its first success criterion is due at the end of Q1: the Web UI should be complete, using "dumb" components wired to real MCP and Inspector Core interfaces. Inspector Core is the shared-code architecture that supplies common MCP and protocol interfaces to every Inspector front-end.